**Reading the clear-tool-uses edit from the inside out (Go, beta)**

The Go literal for clearing old tool results is deeply nested. Assembling it in pieces with the Anthropic Go SDK shows what each layer is.

Start with the three settings. `Trigger` is the only union among them, meaning a struct whose `Of...` field names the chosen variant. Here the variant is `OfInputTokens`, holding a pointer:

```go
trigger := anthropic.BetaClearToolUses20250919EditTriggerUnionParam{
    OfInputTokens: &anthropic.BetaInputTokensTriggerParam{Value: 30000},
}
```

`Keep` and `ClearAtLeast` are ordinary structs, written with a `Value` and no wrapper:

```go
keep := anthropic.BetaToolUsesKeepParam{Value: 3}
atLeast := anthropic.BetaInputTokensClearAtLeastParam{Value: 5000}
```

The numbers 30000, 3 and 5000 are example values. The type names give their units: input tokens for the trigger and for `ClearAtLeast`, tool uses for `Keep`.

One layer out, the settings form a `BetaClearToolUses20250919EditParam`, which enters the list of edits through the `OfClearToolUses20250919` field:

```go
edits := []anthropic.BetaContextManagementConfigEditUnionParam{
    {OfClearToolUses20250919: &anthropic.BetaClearToolUses20250919EditParam{
        Trigger:      trigger,
        Keep:         keep,
        ClearAtLeast: atLeast,
    }},
}
```

The outermost layer is the request. Because context editing is in beta, the parameters are `anthropic.BetaMessageNewParams`, the edits go in an `anthropic.BetaContextManagementConfigParam` assigned to `ContextManagement`, and the call is `client.Beta.Messages.New`. The beta to send is `anthropic.AnthropicBetaContextManagement2025_06_27`.

```go
resp, err := client.Beta.Messages.New(ctx, anthropic.BetaMessageNewParams{
    Model:             "claude-opus-5-6",
    MaxTokens:         16000,
    Betas:             []anthropic.AnthropicBeta{anthropic.AnthropicBetaContextManagement2025_06_27},
    ContextManagement: anthropic.BetaContextManagementConfigParam{Edits: edits},
    Messages:          []anthropic.BetaMessageParam{ /* ... */ },
})
```